Eight tool entries are permitted when Claude runs the notebook and script review command in anthropics/claude-cookbooks. Three are pull request commands run through Bash: `Bash(gh pr comment:*)`, `Bash(gh pr diff:*)` and `Bash(gh pr view:*)`. A fourth Bash entry is `Bash(echo:*)`, and the list ends with `Read`, `Glob`, `Grep` and `WebFetch`. All eight sit on one comma-separated line, the `allowed-tools` field in the frontmatter of `.claude/commands/notebook-review.md`.